**Q: When is it worth bundling real code with a skill instead of letting Claude write it each time?**

A: The skill-creator skill in Anthropic's financial-services repository names two cases for putting executable code in a skill's `scripts/` folder: the same code is being rewritten repeatedly, or deterministic reliability is needed. Its example is `scripts/rotate_pdf.py` for PDF rotation tasks. The benefits it lists are that scripts are token efficient, are deterministic, and may be executed without loading into context. It attaches a caveat as well: Claude may still need to read a script for patching or for environment-specific adjustments.